Task budgets, a beta Claude API feature in which the model sees a token budget and paces itself, have two hazards at the low end. A budget below the documented floor is rejected. A very tight budget can produce refusal-like behavior from the model. The recommended starting value is the 99th percentile of per-task token spend without a budget, tested up or down from there. Task budgets require streaming and are not available on every current Claude model.